**Q: Our Java MCP server refuses to connect to Claude Code, and the error contains `Unrecognized field "form"`. We never defined a field called form. Where does it come from?**

It comes from Claude Code's handshake, which declares an elicitation capability with two modes, `form` and `url`. Servers built on Java MCP SDK 0.11.0 through 0.17.0 can't parse those modes and refuse the connection. Claude Code's own message for this begins `This server (Java MCP SDK 0.17.0 or older) rejected Claude Code's elicitation capability`, but a server can fail with its own text, like yours. Either way the fixes match: upgrade to Java MCP SDK 0.17.1 or later, or set `"bareElicitationCapability": true` on the server's entry (Claude Code v2.1.281 or later) and restart Claude Code.